Bring Your Own Storage (BYOS), the Zoom Video SDK feature that sends cloud recordings directly to Amazon S3, is switched on in Zoom's Developer account web portal. The guide in the Zoom plugin for Claude gives the route as Account Settings → General → Communications Content Storage Location. There the Bring Your Own Storage toggle is turned on, and the customer then clicks Manage Storage followed by Add Storage.